Remote Control is a Claude Code execution environment in which code runs on the user's own machine while the session is controlled from a browser. It lets a person use the web UI while execution and files stay local. Remote Control differs from the Cloud environment, where code runs on Anthropic-managed VMs or on an organization's self-hosted environments instead of the user's computer.